**Setting a monthly cap on Claude Approvals classifier spending**

A monthly ceiling on what Claude Approvals classifier runs cost has to be set by someone with an Owner role. Classifiers answer questions about pull requests for approval rules, and every run of a custom one is billed to usage credits. For organizations in the public beta (Team and Enterprise plans), the Owner opens claude.ai/admin-settings/usage, shown as **Organization settings > Usage**, and sets a spend limit for classifier runs.